Network access during grading is the condition that differs when three Claude models appear together on 463 SWE-bench Pro problems in Anthropic's measurements. Claude Opus 5.5 and Claude Fable 5.1 had it. For Opus 5.5, earlier runs were simply counted again over the smaller set: a pair at `medium` effort, a pair at `high`, and one at `xhigh`. The model whose grading containers had no network access is Claude Fable 5.2, so its comparisons match only the problems, not the grading.